A trader already knows the headline profit forecast for a company and wants the other things that could matter on results day. Page 2 of the report template in S&P Global's earnings-preview-beta skill (part of its plugin in anthropics/financial-services) supplies three short lists below the consensus table. Key Metrics Beyond Headline EPS has 3-5 items, each saying what consensus or management expects and why it matters, with specific numbers. Themes to Watch has 3-5 themes, each forward-looking, specific and no longer than 1-2 sentences. Recent News & Developments has 3-5 material items from the last 60 days, each with a date, a headline and a one-line impact assessment, and it is sourced to Kensho. Older news falls outside that 60-day window.